**What does /monday-brief actually look at?**

`/monday-brief` is a skill in the Claude for Small Business plugin that instructs Claude to read every business tool you've connected. Each tool supplies a different part of the picture: accounting gives cash and receivables, the payment processor gives the sales trend, the CRM gives the pipeline, the calendar gives the week ahead, and email gives anything urgent. From those, Claude writes a single page meant to be scanned in a minute. It reads only what your own account in each tool is able to read.